Two access groups both called "Support" turn up when Dmitri, an IT technician at a travel agency, lists the groups in the agency's Anthropic organization through Terraform. He had planned to look groups up by what they are called and now doubts that this is safe.

His doubt is justified. In the `anthropic_rbac_groups` data source of the Anthropic Terraform provider (public beta), `name` is a String holding the name of the RBAC Group, and it is not uniqueness-enforced, so two groups can share it. Each entry in `items` also has `id`, a String holding the ID of the RBAC Group. Dmitri can key his lookup on that instead:

```hcl
data "anthropic_rbac_groups" "all" {}

locals {
  names_by_id = { for g in data.anthropic_rbac_groups.all.items : g.id => g.name }
}
```